**Which breakout rooms each Zoom role can enter**

Whether a person can walk into a given Zoom breakout room depends on their role in the meeting. A host may enter any of the rooms. A co-host is limited to the rooms that the host has assigned to them, and a participant has no permission to join whichever room they like. The Zoom plugin in anthropics/knowledge-work-plugins records these rules in its breakout rooms reference, under the action "Join any room".